Starting a session with a Claude API agent calls for the agent's ID, and an agent's source file does not contain it. If the agent came from `agents/summarizer.md`, look for the key `"./agents/summarizer.md"` and take the `id` stored there, for example `agent_011CYm1BLqPXpQRk5khsSXrs`. The entry confirms the resource type through `kind` (here `"agent"`) and also carries `version`, `hash` and `stamp`. You find it under `resources` in `claude-lock.json`, the lockfile written by `ant apply` (`ant` CLI 1.30.0 or later).